Counts disagree at a car-rental firm: a nightly job sent 400 requests to keep Claude's Slack configuration in line, yet the change history grew by only a handful of rows. An alert that compares the two numbers fires every morning.

The comparison is the mistake. With the Compliance API on, three kinds of Claude Tag API requests still record no Activity Feed event:

* `GET` requests
* Requests refused before anything is stored
* Requests that change nothing, unless they send a secret

A job that mostly reads settings and rewrites values that are already in place therefore produces few events. The alert should leave reads, refused requests and no-change writes out of its expected count, and handle no-change requests that send a secret separately. The Claude Tag API is in beta for Claude Enterprise organizations only.